**Where you can run Managed Agents tool calls on your own hosts**

Developers on the Claude API, on Claude Platform on AWS, or on Claude Models on Google Cloud (Anthropic managed) can have Claude Managed Agents tools execute on infrastructure they control. Availability is beta on all three, under the header value `managed-agents-2026-04-01`. A team on Google Cloud builds its own worker process, which calls the Environments Work endpoints. The beta feature that these platforms and this header cover is named self-hosted sandboxes.